Claude for Manufacturing skills search four places, in order, whenever they read or write `## Dashboards`, `## Open inquiries` or `## Sourcing events`. First is the Open work page, brought in with `install --kind work`, which puts the blocks at `work_path`. Second is an older block in `CLAUDE.local.md` (Claude Code) or the project's memory (Cowork). Third is a table the person pastes, and a send history is never reconstructed. Last, the skill asks. An older block is moved on the skill's next write:

```
migrate --from <that file> --company <company>
```

The old copy is never deleted or written to again.